Sample code for letting customers pay their own Claude API costs has been copied into a sailing-club newsletter tool. The credentials are in place, and the developer is scanning for anything else that still holds an example value.

Two values do, in every Linked billing sample, whether it uses an SDK, the CLI, cURL against the Claude API, or requests to `auth.claude.com`: the client ID and the redirect URI. The ones printed in the samples must be replaced with those of the developer's own OAuth app. Both appear on the app's page in the Claude Console, so the developer opens that page and copies them from there. Linked billing is part of Claude Platform OAuth, a Beta Service whose endpoints and parameters can change during the beta.